RAG is short for retrieval augmented generation, a technique that joins information retrieval to language model text generation. It has three aims for the generated text: greater accuracy, greater relevance, and better grounding in evidence. A model working with RAG can access and use information that lies outside its training data. As a result, it relies less on memorization, and the factual accuracy of its output improves.